The Canvas API is the approach that the Zoom plugin's Windows Video SDK guide recommends for subscribing to a screen share. With it, the Zoom Video SDK renders the shared screen directly to the app's window handle (HWND). The alternative, the Raw Data Pipe, is labeled advanced. The guide reserves it for apps that need to process the shared screen frames themselves, for example for recording, effects or computer vision.